Opus/PCM audio split into streams per speaker, video frames encoded in H.264, and real-time transcription text carrying speaker labels are what a Zoom meeting bot handles once its media WebSocket is subscribed. These formats are the ones given for an RTMS bot, meaning one built on Real-Time Media Streams, by the RTMS bot guide in the partner-built Zoom plugin of Anthropic's knowledge-work-plugins repository.